A real-estate brokerage posts a chat announcement whenever an agent's personal plugin changes. The bot reads versions through the Plugins API, takes the newest, and declares it live. Recently an agent replied that she was still running the old one.

She was probably right. On January 7, 2027, a rollout began in which a Git-synced update to a member-owned plugin can wait for its content scan while the member keeps the version they already have. During that wait, the newest version and the served version (the one the member actually has) are different.

The bot should stop treating "newest" as "served" and announce only the served version; the Versions and the served version guide covers the distinction. The change reaches organizations gradually, so an organization that hasn't seen a mismatch yet should still update Plugins API code that makes this assumption.